How often an instruction is needed decides where it goes. Rules used on most turns, such as presentation, grounding, and the semantics of cart and checkout, are placed in the system prompt. Customer care, purchase research, memory and personalization, goal planning, and search and discovery are five skills loaded only on demand. The shopping agent in the open-source Claude for commerce blueprint divides its instructions this way.